**Q: I thought saving notes to `/memories` offloads stuff from the context window. I enabled the memory tool and my token count is still enormous. Is it broken?**

It's working as intended. Writing notes with the Claude API's memory tool (`memory_20250818`) doesn't shrink the current session's context window. In the Claude Cookbook context engineering tutorial (March 20, 2026), the first research session had memory enabled and still peaked at 171,935 tokens. Context reached 168,218 tokens after four review documents were read, and it rose to 171,354 after the agent created its notes file.

The payoff from memory comes in later sessions, which can read the notes. To control growth within one session, use tool-result clearing, which drops old tool results, or compaction, which summarizes the conversation.